**Logs show a polite "sorry, I won't do that" paragraph from the Claude API, but `stop_reason` wasn't `refusal` and my fallback model never ran. Bug?**

No, that's expected. Fallback, which sends a request to another model, responds to classifier refusals: cases where a safety classifier declines the request and the response has `stop_reason` set to `refusal`. An answer that declines in ordinary text is a different kind of decline, and it doesn't trigger fallback.

In the Python SDK, such an answer takes the `else` branch of a refusal check and prints like any other text:

```python
if response.stop_reason == "refusal":
    print("This request was declined.")
else:
    for block in response.content:
        if block.type == "text":
            print(block.text)
```